With an OAuth access token in hand, a backend engineer at a real-estate agency wants the credential that lets her bot enter Zoom meetings limited to signed-in users.

She needs a ZAK token (Zoom Access Key). The Zoom plugin's bot authentication reference, in Anthropic's knowledge-work-plugins repository, gives this call:

```bash
curl -X GET "https://api.zoom.us/v2/users/me/token?type=zak&ttl=7200" \
  -H "Authorization: Bearer {access_token}"
```

The query asks for `type=zak` with `ttl=7200`, and the header passes her access token as a Bearer token. Zoom answers with JSON, and the ZAK is in the `token` field:

```json
{
  "token": "eyJ0eXAiOiJKV1QiLCJhbGciOiJIUzI1NiJ9..."
}
```

The call requires the OAuth scope `user:read:zak`, so her app has to have that scope. The returned token proves the bot is authenticated as a specific Zoom user.